**What is Anthropic's "Eval-Driven Agent Development" workshop about?**

Eval-Driven Agent Development is a hands-on workshop kept in Anthropic's `cwc-workshops` GitHub repository, which collects materials from Anthropic-run Code with Claude workshops. Participants work with a Claude Managed Agent that generates slide decks. They first build an eval for it, meaning a way to score the decks it produces, and then iterate the agent against that eval to see what the eval reveals. The files sit in the `eval-driven-agent-development` directory. They are published as workshop materials only: they are not maintained, and the repository does not accept contributions.